**Q: I'm new to this and a bit lost. The Claude API calls for managing a federation rule's workspaces want some kind of admin token. Where do I get one?**

There are two ways to get the OAuth access token with the `org:admin` scope that these beta endpoints require. The first is to log in from the command line and request that scope:

```
ant auth login --scope org:admin
```

The second is a workload identity federation rule; workload identity federation is abbreviated WIF. A token from either route satisfies the requirement for all three federation rule workspace operations in the Claude API: Add Federation Rule Workspace, List Federation Rule Workspaces and Remove Federation Rule Workspace. An Admin API key is a different credential and does not work for any of them.